**Q: I thought GleanMark was basically a name checker with one search tool. Does it have lookups for things like ownership history or a client's board activity?**

GleanMark offers more than a name check. The trademark plugin for Claude has many lookup tools, including:

- `get_chain_of_title`
- `get_cited_mark_history`
- `get_class_relationships`
- `get_fame_profile`
- `get_correspondent_marks`
- `get_correspondent_specialization`
- `get_client_portfolios`
- `get_client_ttab_activity`

In the last name, TTAB means the Trademark Trial and Appeal Board. These lookup tools only read. Keep GleanMark's account rule in mind for client data: public research needs no account, but Claude can read your own portfolios, clients and deadlines only when you are signed in with a GleanMark account, and within your plan.